Opening a Python MCP (Model Context Protocol) server for testing in the browser takes two steps. First, activate the Python environment of the project, using the command listed in its README. Second, from that activated environment, pass the server's file name, such as `mcp_server.py`, to the Python MCP SDK's development command:

```bash
mcp dev mcp_server.py
```

This `mcp dev` command is what starts the MCP Inspector.